Code written for earlier Claude models may set a manual thinking budget through `budget_tokens`, a mode known as extended thinking. Claude Sonnet 5.6 works another way: the model itself judges how much thinking to do, and this behavior is permanently active. Its name is adaptive thinking. The control left to the developer is effort, which governs thinking depth and has a Claude API default of `medium` for this model.